**I've set headers for our managed connectors in Claude Desktop on third-party (3P). I assume they also get sent to a connector's sign-in page when that page is hosted at a different address?**

They don't. According to Anthropic's December 12, 2026 changelog, since December 4 the headers an admin sets for managed connectors go only to each connector's own address. If a connector's sign-in page sits at another address and needs those headers, there are two ways to keep sign-in working: move the page to the connector's address, or exempt it at your gateway. This applies to Claude Desktop on 3P, the setup where Claude runs through a provider your organization chooses. Connectors are what let Claude work in other apps.